A wedding videographer has a folder of handheld clips from a reception. The footage shakes, the dim hall left it grainy, and some shots came from an older camera at a lower resolution. She already works with an AI agent and wonders whether it could take over the cleanup on her Windows desktop.

AI Video Enhancer Studio, a plugin listed in the Claude marketplace, fits this job. According to its listing, it lets an AI agent use the AI Video Enhancer Studio software on a Windows PC for four kinds of work: upscaling, stabilizing, denoising and frame-rate conversion. Stabilizing addresses the shake, denoising the grain, and upscaling the low-resolution shots, while frame-rate conversion changes how many frames per second a clip has. The listing states that these operations run on an NVIDIA RTX GPU, so her PC needs one.